Enterprise users get no automatic notice when their organization enables the browser in the Claude desktop app, which leaves the announcement to internal channels. The change itself, in either direction, is made by someone signed in to Claude as an Owner or Primary Owner. On both Team and Enterprise plans, that person opens **Organization settings > Capabilities** and uses the setting called **Built-in browser**.